**Q: We pushed our configuration for Claude Desktop on third-party (3P) this morning while people had the app open. The keys look correct, yet they see the claude.ai sign-in screen. What did we miss?**

The timing is a likely cause. The standard claude.ai sign-in screen on a configured device means that the configuration was not read, and one common reason is that it was applied while the app was running. Have each user fully quit Claude Desktop and relaunch it.

If the sign-in screen remains after the relaunch, move on to the other common causes: a missing or misspelled `inferenceProvider` key, a mix-up between the local config file and the managed location, both a user profile and a machine profile on macOS, or `HKLM` machine policy overriding `HKCU` on Windows.